Every morning, a newsroom's briefing agent reads a city council page whose address is written into its system prompt. After the team moves self-hosted Claude Managed Agents from 0.18.0 to 0.20.0, the agent is refused when it tries to open that page, and the inference bill for the other agents that read web pages goes up.

Both symptoms trace to `web_fetch`, the tool that retrieves a page by URL. In 0.20.0 it fetches only URLs that come from certain sources, and a system prompt isn't one of them. The fix is to move the council address out of the system prompt and send it in a user message.

The higher cost is expected behavior. Each `web_fetch` call in 0.20.0 makes an extra model request, and the inference provider bills for that request. The newsroom should count it when estimating what a fetch-heavy agent spends.